**Need a minimal Java snippet with the context editing beta on. Anyone?**

*Anthropic Java SDK, Claude Opus 5.6. One message is enough.*

Here is a complete call. The header constant carries the name "context management": `AnthropicBeta.CONTEXT_MANAGEMENT_2025_06_27`.

```java
AnthropicClient client = AnthropicOkHttpClient.fromEnv();

BetaMessage message = client.beta().messages().create(
    MessageCreateParams.builder()
        .model(Model.CLAUDE_OPUS_5_6)
        .maxTokens(1024L)
        .addBeta(AnthropicBeta.CONTEXT_MANAGEMENT_2025_06_27)
        .addUserMessage("Hello, Claude")
        .build());
```

Three details mark this as a beta request. It goes through `client.beta()`, the `.addBeta()` line adds the beta header that enables context editing, and the result is a `BetaMessage`. Take `MessageCreateParams` and `BetaMessage` from the `com.anthropic.models.beta.messages` package, and `AnthropicBeta` from `com.anthropic.models.beta`.